One session ID is the only argument that `ant beta:sessions connect` takes, and with it Anthropic's `ant` CLI shows an existing Claude Managed Agents session in either of two views. The bare command opens a terminal view. Adding the `--web` flag switches to the Console session viewer, which the CLI serves locally.

```sh
ant beta:sessions connect sesn_011CZkZAtmR3yMPDzynEDxu7          # terminal view
ant beta:sessions connect sesn_011CZkZAtmR3yMPDzynEDxu7 --web    # Console session viewer, served locally
```